**Long tool documentation doesn't all reach the model**

Sofia maintains an MCP server, a program that supplies tools to Claude Code, for her company's warehouse system. Its server instructions run to about 6,000 characters, and she has been cutting useful guidance to squeeze them shorter.

Claude Code limits the length of the MCP tool descriptions and MCP server instructions that it sends to the model. There are two default limits: 4096 characters, and 16384 characters for the description of a tool that Claude loads through tool search. `CLAUDE_CODE_MAX_MCP_DESCRIPTION_LENGTH` sets a different maximum.

```bash
export CLAUDE_CODE_MAX_MCP_DESCRIPTION_LENGTH="20000"
claude
```

The value replaces both defaults, so `8000` would fit Sofia's instructions but would also lower the 16384 limit. Only a positive whole number in plain digits is accepted; with anything else, the defaults apply. The variable requires Claude Code v2.1.280 or later.